**Will fetching a redacted version fail?**

*I expected an error when pulling a redacted memory version on Amazon Bedrock, so my code treats any successful response as normal data. How should I detect redaction?*

Retrieval of a redacted version succeeds, so success alone tells you nothing about redaction. In the beta Claude API on Amazon Bedrock, Retrieve a Memory Version returns the redacted version with four fields set to `null`:

- `content`
- `path`
- `content_size_bytes`
- `content_sha256`

To find out whether a version was redacted, check `redacted_at`. Don't rely on a `null` `content` as the signal: the documented example response has `"content": null` together with `"redacted_at": null`, while its `path`, `content_size_bytes`, and `content_sha256` all have values.